"Give it everything, just in case" was the rule when a law-office scheduling agent was set up, so it carries dozens of packaged procedures, including slide-deck handling that it never uses. Receptionists now wait noticeably before a session is ready.

Those packages are skills in Claude Managed Agents (beta, header `managed-agents-2026-04-01`), reusable resources that give an agent domain expertise, and each one has two costs. Every added skill takes a modest amount of the session's context window, because its instructions and metadata are added to help the model use it. Mounting more skills also increases the time that the session's sandbox takes to start.

The fix is to attach only the skills each agent needs for its task. For the scheduling agent, the developer keeps the booking procedure in the `skills` array and leaves out `pptx` and the other unused entries.